**qpdf as a repair tool for corrupted PDFs**

qpdf is a command-line tool that the PDF skill's advanced reference, `skills/pdf/REFERENCE.md` in Anthropic's anthropics/skills repository, uses to repair corrupted PDFs. The reference gives two commands in order, both run against the same damaged file. The first uses the `--check` option and the second uses the `--replace-input` option. In the example the file is named `corrupted.pdf`.

```bash
# Use qpdf to repair
qpdf --check corrupted.pdf
qpdf --replace-input corrupted.pdf
```